**Q: I've tracked my budget for years and prefer looking at charts. I assume Claude's Personal Finance only gives chat replies?**

That assumption is mistaken. Personal Finance in Claude, which reads the bank and card accounts you connect, can also build visual views when you ask for them. Anthropic lists three kinds of request: a weekly spending chart, a calendar of what's due, and a dashboard of the numbers you choose.

Claude builds the view, and you can keep adjusting it afterward, so the first version doesn't have to be the final one. With a dashboard, the choice of numbers is yours. These views sit alongside ordinary questions such as "Am I spending more than I make?", which Claude answers in everyday language.